**Got a 503 while writing Claude project tags. Did it fail? Safe to resend?**

You can't conclude that it failed. A write to Update Project Tags in the Claude Admin API (`POST /v1/organizations/apps/projects/{claude_project_id}/tags`) that returns `503` may have applied. Resending is fine, because retrying that write is safe.

In practice, have your client send the same request again instead of recording the update as lost. On the project that the request names, all of the changes apply or none do, so the `503` didn't leave half of them in place. This endpoint is in beta for eligible Claude Enterprise organizations.